Mei, a new backend developer, installed a Claude Code add-on a friend recommended, and its behavior never appears. She suspects her employer's rules but can't tell.

The add-on is a mod, a plugin that runs code inside Claude Code, and her company deploys a policy mod, `acme-guard`, that leaves out users' mods calling `$.process.run`. The evidence is in her debug log. She can start a session with `claude --debug` and look for a line that includes:

```text
hooks module left out by acme-guard
```

In a session that hot-reloads a plugin directory, that line also reaches the transcript. The wording depends on version: before Claude Code v2.1.326, she should search for `refused by acme-guard:` instead, which is followed by the reason the policy mod gave.